**Is `inference_geo` checked only against my subagents? The agents in my workflows list seem like a separate concern.**

They're checked as well. In Claude Managed Agents (beta), an agent pins an inference geography through `inference_geo` in the `model` of its agent definition. Two arrangements are valid: the lead agent and every agent in both `subagents.predefined_agents` and `workflows.predefined_agents` pin the same geography, or none of them pins one. A single pin on any of these agents therefore requires the same pin on all the others.

A mismatch in either list is rejected with a 400 validation error. The check runs at two points: when the agent is saved, and when an override passed at session creation changes any of the pins.